Every player message in a fantasy role-playing game goes to the Claude API along with a huge block of world lore. The developer notices a pause before anything at all comes back and wonders whether she can remove it entirely.

That pause is time to first token (TTFT): how long after a request is sent the response starts. The first token counts even when it is thinking rather than text. TTFT has two parts. One is a floor that depends on the model. The other is the time to read whatever part of the prompt isn't cached.

The floor stays as long as she keeps the same model, so the pause can't reach zero. The uncached lore is the part that caching addresses. Caching's gain in seconds can be too small to see, so she should time the cached and uncached versions side by side on the same tasks.